`session.agent.model.inference_geo` echoes the geography that a Claude Managed Agents (beta) session was pinned to by its `model` override. This Python example pins model requests to US inference on `claude-opus-5-6`:

```python
session = client.beta.sessions.create(
    agent={
        "type": "agent_with_overrides",
        "id": agent.id,
        "model": {"id": "claude-opus-5-6", "inference_geo": "us"},
    },
    environment_id=environment.id,
)
print(f"Inference geo: {session.agent.model.inference_geo}")
```

The model's `id` appears next to `inference_geo` because the override replaces the agent's `model` object in full. The value is validated against the workspace's `allowed_inference_geos` when the session is created.